`GET /phone/call_logs` is a legacy Zoom Phone endpoint, and the API migration map in the phone skill of the Zoom plugin, a partner-built Claude plugin, sends it to `GET /phone/call_history`. The form that takes an identifier moves in the same way, with its path parameter changing from `callLogId` to `call_history_uuid`:

```
GET /phone/call_logs             -> GET /phone/call_history
GET /phone/call_logs/{callLogId} -> GET /phone/call_history/{call_history_uuid}
```